# Upgrade Briefing: What Was Replaced, Moved or Deprecated in Claude Code 2.1.6 to 2.1.19

Teams moving through these Claude Code versions met five changes that affected existing habits, links or files.

**MCP server toggling (2.1.6).** The ability to @-mention an MCP server in order to enable or disable it was removed. The replacement is `/mcp enable <name>`.

**Web addresses (2.1.7).** OAuth and API Console URLs changed from console.anthropic.com to platform.claude.com.

**Installation method (2.1.15).** Installations made through npm began to show a deprecation notification. It told users to run `claude install` or to see https://code.claude.com/docs/en/setup for more options. That release also improved UI rendering performance with React Compiler.

**Task system (2.1.16 and 2.1.19).** A new task management system arrived in 2.1.16, with new capabilities such as dependency tracking. Version 2.1.19 then added an environment variable, `CLAUDE_CODE_ENABLE_TASKS`. Setting it to `false` kept the old system, and this was described as temporary.

```bash
CLAUDE_CODE_ENABLE_TASKS=false claude
```

**Custom command arguments (2.1.19).** The syntax for an indexed argument moved from `$ARGUMENTS.0` to the bracket form `$ARGUMENTS[0]`. Alongside it came a shorthand, `$0`, `$1` and so on, for accessing individual arguments in custom commands.

In summary, the @-mention toggle was removed, npm installation was deprecated with a notice, the URLs and the argument syntax were changed, and the old task system stayed reachable for a temporary period through an environment variable.